**Getting an environment ID and key without the Claude Console**

Your own workers need an environment to serve and a key for it, and for a self-hosted Claude Managed Agents server both come from the command line rather than the Claude Console. At the top level of the release archive, with the server API key in `ANTHROPIC_API_KEY`, run:

```bash
echo "$ANTHROPIC_API_KEY" | ./cma-server-admin bootstrap -base-url http://127.0.0.1:8400 -name my-env -key-file -
```

This example names the environment `my-env` and assumes workers on the machine running the quickstart stack. The tool is the admin CLI, `cma-server-admin`.